**I copied an example classifier for Claude Approvals and it says `model: opus`. Am I stuck with that, or can I use something cheaper?**

You can change it. The `model` key in a custom classifier's `def.yml` sets which model answers the question, and picking a lower-cost one is a way to reduce the bill, since runs are billed by tokens to your organization's usage credits. For example, switch from `opus` to `sonnet`:

```yaml
# .claude/classifiers/change_risk/def.yml
model: sonnet
```

The edit counts once it's on the default branch. After that merge, the classifier runs again at each open pull request's next evaluation, and those runs are billed. Claude Approvals is in public beta for Team and Enterprise organizations.